**Written memory in Claude Code and claude.ai**

Written memory, the notes that carry information between Claude's conversations, lives in different locations depending on the product. Claude Code reads CLAUDE.md files throughout a codebase. In claude.ai, memory is kept in the settings. The process is the same in both: Claude writes important information down, and a later instance of Claude reads it back at the start of the next conversation.